Claude Platform on AWS has its own API keys, and you create them in the AWS Console. This makes it a special case for key management. Ordinary Developer API keys (personal keys, service account keys and legacy workspace keys) are secrets created in the Claude Console, on the API keys page at `platform.claude.com/keys/api-keys`. A team that uses Claude Platform on AWS goes to the AWS Console for its key instead.